**Our public university has Claude Enterprise, and that's a paid plan, so we get the Holiday 2026 double usage too, right?**

No, paying isn't enough on its own. Claude's Holiday 2026 usage promotion, which doubles how far usage goes from December 21, 2026 to January 3, 2027, doesn't include Enterprise plans for public universities. It also leaves out Enterprise plans for government agencies and public schools, usage-based Enterprise plans, HIPAA-enabled Enterprise organizations, and Free plans. Separately, Anthropic may leave out accounts that were flagged for possible abuse. Anyone who believes Anthropic got it wrong can contact Support: https://support.claude.com/en/articles/9015913-how-to-get-support